**Briefing: multiagent rosters and session threads in Claude Managed Agents on Amazon Bedrock**

In the Claude Managed Agents beta API for Amazon Bedrock, a multiagent session can have a coordinator whose `agents` array holds the full agent definitions that it may spawn as session threads. Each item in that array is a `BetaManagedAgentsBedrockSessionRosterEntry`, a session-resolved multiagent roster entry. The type has a single definition: `BetaManagedAgentsBedrockSessionThreadAgent`.

Three endpoints manage the threads of a session. A client sees all of them with `GET /anthropic/v1/sessions/{session_id}/threads`. To retrieve one, it calls `GET /anthropic/v1/sessions/{session_id}/threads/{thread_id}`. Archiving a thread takes a `POST` to `/anthropic/v1/sessions/{session_id}/threads/{thread_id}/archive`.

Two further endpoints read what happens inside a thread. List Session Thread Events is `GET /anthropic/v1/sessions/{session_id}/threads/{thread_id}/events`, and Stream Session Thread Events is `GET /anthropic/v1/sessions/{session_id}/threads/{thread_id}/stream`. The second path deserves attention from anyone who builds it by analogy with the session stream. The stream for a whole session ends in `/events/stream`, but the stream for a thread ends in plain `/stream`.

Code that consumes thread events cannot assume one event type for built-in tool results. Such a result can come as `user.tool_result` or as `agent.tool_result`, so a handler needs to cover both. The same holds when events are listed or streamed for the session as a whole rather than for a single thread.